**Getting a written report out of a Claude Managed Agents session**

An agent has been asked for a market summary, the run has finished, and the application now needs to find the file. In Claude Managed Agents, the lookup is a file listing restricted to that one session, with the session's ID passed as `scope_id`:

```
files.list({scope_id: session.id, ...})
```

Here `...` marks the other arguments of the call. On the session's side, the directory in which such artifacts land is `/mnt/session/outputs/`.